`md5` in the Claude Compliance API's `GeneratedFileRetrieveResponse`, the metadata object for a file the assistant created via tool use, is the MD5 hash of the stored file written in lowercase hex. It is null when no stored hash is available. The sibling `/content` endpoint, which downloads the file, also sets a `Content-MD5` header. That header is base64 per RFC 1864 and is computed over the exact served bytes.

```
md5: string or null
```